**Q: Where do I find the container ID in a PTC response, and what happens if the container times out mid-run?**

Read `response.container.id`. The expiration is in `response.container.expires_at`. In the Claude Cookbook tutorial of November 24, 2025, the Python agent for Programmatic Tool Calling (PTC), where Claude's code calls tools in a code execution container, checks these after each response from `client.beta.messages.create`:

```python
if hasattr(response, "container") and response.container:
    container_id = response.container.id
    print(f"\n[Container] ID: {container_id}")
    if hasattr(response.container, "expires_at"):
        print(f"[Container] Expires at: {response.container.expires_at}")
```

The saved `container_id` is passed with later requests so that execution stays stateful. If the container has expired, the workflow must be restarted. The tutorial's own expense-analysis run completed before its container expired.